Mockups reach a mobile developer as links from colleagues, and he wants the Claude plugin being customized for his team to name the right application for them. Anthropic's knowledge-work-plugins repository has guidance on finding that name. Its cowork-plugin-customizer skill includes search-strategies.md, a reference file of query patterns for gathering organizational context during plugin customization. The design entry suggests one search covering three products:

```
"Figma" OR "Sketch" OR "Adobe XD"
```

Alongside the query, the reference names what to look for: design file links and handoff discussions. The links his colleagues send are examples of the first clue, and their conversations about passing finished mockups to developers are examples of the second. Design is one of six tool categories in the file, along with source control, project management, chat, analytics and CRM.